# Briefing: Traceability of Calculated Values in ASM

**Subject.** The instrument-data-to-allotrope skill, in the Bio-Research plugin of `anthropics/knowledge-work-plugins`, comes with a field classification guide for mapping raw instrument output to the Allotrope Simple Model (ASM). The guide sets a rule for calculated values, those computed from other measurements.

**The rule.** Every calculated value is always linked to the data it came from, using a `data-source-aggregate-document`. That object contains a `data-source-document` array, and each entry names a `data-source-identifier` and a `data-source-feature`. It appears next to `calculated-data-name`, `calculated-result` (a value and a unit) and `calculated-data-identifier`.

```json
{
    "calculated-data-name": "DIN",
    "calculated-result": {"value": 5.8, "unit": "(unitless)"},
    "calculated-data-identifier": "TEST_ID_147",
    "data-source-aggregate-document": {
        "data-source-document": [{
            "data-source-identifier": "TEST_ID_145",
            "data-source-feature": "sample"
        }]
    }
}
```

In the guide's words, this declares: "DIN 5.8 was calculated from the sample at `TEST_ID_145`."

**The rationale.** The guide gives three reasons for the link.

- Audits need proof that a value came from specific raw data.
- Debugging depends on tracing an unexpected result back to its source.
- Reprocessing requires knowing which inputs to re-analyze if algorithms change.

**What the links point at.** The links work through identifiers, and the guide calls for unique IDs on measurements, peaks, regions and calculated values. A consistent naming pattern should be used, for example `INSTRUMENT_TYPE_TEST_ID_N`.

**The result.** With unique IDs and source links in place, the output supports bidirectional traversal. A reader can start from a calculated value and reach the raw data behind it, or start from a piece of raw data and find every value derived from it.